An agency runs a separate agent for each of its clients, and Dmitri has been squeezing the client, owner and environment into each agent's name, which now reads like `acme-priya-staging-copywriter`. He wants somewhere tidier to keep those labels.

The optional `metadata` parameter in Claude Managed Agents (beta) is meant for arbitrary key-value pairs, with strings as the values. He sends it in the body of `POST /v1/agents` along with the header `anthropic-beta: managed-agents-2026-04-01`, and `name` goes back to being a human-readable name.

```json
{
  "model": "claude-sonnet-5-6",
  "name": "Copywriter",
  "metadata": {"client": "acme", "owner": "priya", "env": "staging"}
}
```

Three limits apply. An agent carries at most 16 pairs, a key can be up to 64 characters, and a value can be up to 512 characters. Three short labels fit easily, while a multi-page client brief would not fit in one value.